Because she had switched off the automatic tidying of inactive sessions, the lead developer of a comic-lettering tool believed that her agents' working files were safe during a rollback. The tool runs on self-hosted Claude Managed Agents, and artists had opened many new sessions since the backup.

Turning idle cleanup off doesn't cover those sessions. In a database restore, the step that starts the sandboxes permanently deletes the `/workspace` files of every session created since the backup, even with idle cleanup off. That step is the sandbox chart's `helm upgrade` on Kubernetes and `docker compose up --build -d` on Docker Compose.

Before running it, she saves the `/workspace` files worth keeping to one `.tar` file per session and checks each with `tar -tf`. An agent wrote those files, so she treats them as untrusted, unpacks them in an empty directory, and doesn't run `git` there.